A pharma team lead receives a table of designed binders from a collaborator, each with a high score from a structure predictor, and asks herself whether that score is enough. The binder-gauntlet skill, published in Anthropic's anthropics/life-sciences repository, holds that a predictor's interface confidence is the field's standard first filter and only that. It supplies the remaining computational diligence a protein-engineering or pharma team expects beside such a table, in three parts. Part A gathers evidence, with controls, that the binding claim survives checks the design loop did not optimise against. Part B gives a developability profile of each design. Part C is an honest dossier stating what was not checked. The skill is target-agnostic and tool-agnostic, working with whichever predictors and utilities are installed, though it names common open tools and literature thresholds, collected in `references/thresholds.md`.